# Tool input types in the TypeScript Agent SDK

Each built-in Claude Code tool accepts input of a known shape. The TypeScript Agent SDK exports those shapes from `@anthropic-ai/claude-agent-sdk/sdk-tools` so that application code can interact with tools in a type-safe way. `ToolInputSchemas` is the union of those input types.

```typescript
import type { ToolInputSchemas } from "@anthropic-ai/claude-agent-sdk/sdk-tools";
```

The union's members include the following types, grouped here by theme:

- **Files and notebooks:** `FileReadInput`, `FileWriteInput`, `FileEditInput`, `GlobInput`, `GrepInput`, `NotebookEditInput`
- **Shell and watching:** `BashInput`, `MonitorInput`
- **Web:** `WebFetchInput`, `WebSearchInput`
- **Delegation and questions:** `AgentInput`, `AskUserQuestionInput`
- **Tasks and todos:** `TaskCreateInput`, `TaskGetInput`, `TaskListInput`, `TaskStopInput`, `TaskUpdateInput`, `TodoWriteInput`
- **MCP:** `McpInput`, `ListMcpResourcesInput`, `ReadMcpResourceInput`, `ReadMcpResourceDirInput`, `RefreshMcpToolsInput`
- **Cron:** `CronCreateInput`, `CronDeleteInput`, `CronListInput`
- **Plan mode and worktrees:** `EnterPlanModeInput`, `ExitPlanModeInput`, `EnterWorktreeInput`, `ExitWorktreeInput`
- **Others:** `ArtifactInput`, `ProjectsInput`, `PushNotificationInput`, `RemoteTriggerInput`, `ReportFindingsInput`, `ScheduleWakeupInput`, `ShowOnboardingRolePickerInput`, `WorkflowInput`

A type's name does not always match the name of its tool. The `Edit` tool, for example, takes `FileEditInput`.

The word "Task" needs particular care. `AgentInput` describes the `Agent` tool, which launches a new agent to work through complex, multi-step tasks autonomously. That tool was previously called `Task`, and the old name is still accepted as an alias whenever the tool is available to the session. For backward compatibility, the init message (`SDKSystemMessage`) lists it in its `tools` array as `Task`. An entry reading `Task` in that array therefore refers to the tool typed by `AgentInput`. `TaskCreateInput` and the other task types are separate members of the union.